**Claude Agent SDK with pip on a Mac or Linux machine: what are the steps?**

*I don't use uv, just plain pip. What's the install sequence?*

Create a virtual environment, activate it, and then install the package. On macOS or Linux the commands for the Python Claude Agent SDK are:

```bash
python3 -m venv .venv
source .venv/bin/activate
pip install claude-agent-sdk
```

The first line creates the environment in a folder named `.venv`, the second activates it, and the third installs `claude-agent-sdk`. Keep that order, so the environment is active when pip runs. The quickstart requires Python 3.10 or later. These commands apply to macOS and Linux only, since Windows uses `py -m venv .venv` and a PowerShell activation script.